**I'm new to this. I have an API key for our organization, so can I assume it works for the artifact analytics call, and where does it go in the request?**

Check the key's scope first. The Get Artifact Activity endpoint of the Claude API, `GET /v1/organizations/analytics/artifacts`, requires an API key with the `read:analytics` scope, so holding a key is not enough on its own. Send the key as a bearer token in the `Authorization` header:

```bash
curl -G https://api.anthropic.com/v1/organizations/analytics/artifacts \
    -H 'anthropic-version: 2026-10-21' \
    -H "Authorization: Bearer $ANTHROPIC_API_KEY" \
    -d 'date=2026-09-01'
```

Here `$ANTHROPIC_API_KEY` is a shell variable that holds your key, and the header reads `Authorization: Bearer` followed by that key.